The `budget` parameter of Update Deployment (`POST /v1/deployments/{deployment_id}`, beta) sets the spend ceiling for future sessions of a Claude Managed Agents deployment. A new value fully replaces the old one, and omitting it preserves the ceiling. Sending null clears it, so sessions created afterwards are uncapped:

```json
{"budget": null}
```

The deployment agent's model must have a public list price, or the request is rejected. A multiagent roster is re-validated in full when each fire of the deployment copies the cap, and that check fails closed the same way.